When a user describes a Hyperliquid perpetual futures strategy, Claude can build it from a set of strategy components supplied by a marketplace plugin. Three of that plugin's tools are named for components: `keel_components_compose_help`, `keel_components_detail_batch` and `keel_components_search`. Four more are named for strategies: `keel_strategy_compose`, `keel_strategy_diff`, `keel_strategy_fork` and `keel_strategy_get`. All seven belong to Keel and appear in the tool list on its Claude marketplace page.